After approving eight tool connections for Claude Code, Samir keeps getting the same message from developers at his fintech company: "Where do I browse the approved ones?" He has searched the menus for a store-like screen to point them to and found none.

Claude Code doesn't have a built-in MCP server registry that users can browse and install from. With the approved catalog pattern (`allowedMcpServers` plus `allowManagedMcpServersOnly: true`), telling people what is on the list is the administrator's job, and Samir has two ways to do it. He can share the approved list, together with the `claude mcp add` command for each server, somewhere users will find it, such as an internal wiki. Or he can distribute the servers as plugins through a managed plugin marketplace, so developers browse and install them from `/plugin`.